# Code review: an Alpine Linux setup script for Claude Code

The script under review installs Claude Code from its apk repository and then tries to move the machine to the `latest` channel:

```sh
wget -O /etc/apk/keys/claude-code.rsa.pub \
  https://downloads.claude.ai/keys/claude-code.rsa.pub
echo "https://downloads.claude.ai/claude-code/apk/stable" >> /etc/apk/repositories
apk add bash claude-code
# move to latest; Claude Code will update itself from here
echo "https://downloads.claude.ai/claude-code/apk/latest" >> /etc/apk/repositories
```

**What is right.** The first three commands are the correct way to install from the `stable` channel: they download the key to `/etc/apk/keys/claude-code.rsa.pub`, append the stable repository, and add `bash` together with `claude-code`.

**Comment 1: the key is never checked.** Verify the signing key before trusting it. Add this after the `wget` line and compare the output with `395759c1f7449ef4cdef305a42e820f3c766d6090d142634ebdb049f113168b6`:

```sh
sha256sum /etc/apk/keys/claude-code.rsa.pub
```

**Comment 2: the channel switch is incomplete.** Changing to `latest`, the channel that serves every release as soon as it ships, takes two steps. The stable repository line has to be removed and the latest one added, but the script only appends. Replace the final line with:

```sh
sed -i '\|downloads.claude.ai/claude-code/apk/stable|d' /etc/apk/repositories
echo "https://downloads.claude.ai/claude-code/apk/latest" >> /etc/apk/repositories
```

**Comment 3: the code comment is wrong.** Claude Code does not auto-update an installation that came from apk, and the same holds for apt and dnf. Newer versions arrive when the system is upgraded in the usual way. Correct the comment and note the upgrade command for whoever maintains the machine:

```sh
apk update && apk upgrade claude-code
```